An auction house's lot-description tool has a small server between its webpage and Claude. The server copies each incoming request, headers included, attaches the credential, and sends it onward. Its author is puzzled that the Claude API handles this traffic as if no server existed.

Copying the headers is the problem. The browser added an `Origin` header, and a request passed along unchanged still has it. The API therefore counts it as a browser request. It is accepted only with `anthropic-dangerous-direct-browser-access: true`, and settings such as legacy zero data retention (Legacy ZDR) or HIPAA readiness block it even then, with a 401 `authentication_error`.

The server should read the lot details from the incoming request and create a new request to the Claude API. Server-side HTTP clients normally add no `Origin`, so neither the header rule nor the block applies to the new one.